Writing a file and calling the Claude API are two separate routes to a memory store, and a `limited` cloud sandbox in Claude Managed Agents (beta) treats them differently. An API request that updates a memory is rejected with 403. A file read or write by the agent still goes through, provided the store's access mode permits it. The files in question belong to the memory stores mounted under `/mnt/memory/`.